**Q: My MCP server opens one Slack listener per subscription, so I already know who each message is for. Is there a way to skip the fan-out?**

Yes, that is targeted emit. The non-normative SDK guidance in SEP-3415, the MCP Events Extension (created 2026-10-05), lets the server send an event to one subscription by passing its ID to `server.emit()`. In Python:

```python
async def on_slack_message(subscription_id, message):
    server.emit(Event(
        name="slack.message",
        data={"text": message.text, "channel": message.channel, ...}
    ), subscription_id=subscription_id)
```

It is appropriate when the server has set up an upstream listener per subscription and already knows which subscription the event belongs to. The other pattern, broadcast emit, omits `subscription_id` and fits upstreams that deliver all events regardless of subscription arguments.